**I'm a beginner and only have single questions working with `@anthropic-ai/sdk`. How do I include Claude's earlier answer in my next request?**

Put the earlier answer in the `messages` array with the role `assistant`, between the two `user` messages. In the Claude TypeScript SDK the array is typed as `Anthropic.MessageParam[]` and goes to the same `client.messages.create` call you already use:

```typescript
import Anthropic from "@anthropic-ai/sdk";

const client = new Anthropic();

const messages: Anthropic.MessageParam[] = [
  { role: "user", content: "My name is Alice." },
  { role: "assistant", content: "Hello Alice! Nice to meet you." },
  { role: "user", content: "What's my name?" },
];

const response = await client.messages.create({
  model: "claude-opus-5-6",
  max_tokens: 16000,
  messages: messages,
});
```

The name is available to `claude-opus-5-6` because the first exchange travels with this request. The Claude API is stateless, so unless you use a message thread, each later call needs the full history again.